Responsibility for following child safety and data privacy regulations rests with the organization that offers minors a product built on Anthropic's API(s). The duty extends to all applicable regulations, and the United States' Children's Online Privacy Protection Act (COPPA) is one example among them. Anthropic sets out this responsibility under "Regulatory Compliance" in its guidelines for organizations that serve minors.